"Please never edit the recipe sheets" appears three times in the prompt of a craft brewery's batch-planning agent. The developer still compares the sheets by hand each week, in case something changed.

Claude Managed Agents offers an enforced setting for this. The sheets live in a memory store, the beta feature for text documents that persist across sessions, and a store attaches as `read_write` unless the request says otherwise. With `"access": "read_only"`, the restriction applies at the filesystem level: the store is mounted as a directory in the session's sandbox, and that mount rejects writes. Reference material, shared lookups and any other store the agent doesn't need to modify should get this mode. The Python call:

```python
session = client.beta.sessions.create(
    agent=agent.id,
    environment_id=environment.id,
    resources=[
        {"type": "memory_store", "memory_store_id": store.id, "access": "read_only"}
    ],
)
```

On Amazon Bedrock, the agent reaches stores through service-run memory tools instead of a mount.